Circleback, a platform that turns meeting conversations into structured insights, used two Claude models at the time of Anthropic's case study about it: Claude Haiku 3.5 and Claude Sonnet 4. The company integrated both models throughout its platform, where they powered what the case study calls comprehensive meeting intelligence.